Consider three moments in one session of Anthropic's Python orchestration mode example for the Claude API, which uses `claude-opus-5-6`. First, the user explicitly asks for a workflow, and that request permits fanning work out to parallel agents. Next, a mid-conversation system message (a feature limited to the models and platforms that support it) confirms orchestration mode is on, so permission stands with no further request, though each fan-out multiplies token usage. Finally, another system message turns the mode off and the opt-in rule returns. The description of the `Workflow` tool defines these rules, ending with:

```python
"When a system message says the mode is off, revert to the opt-in rule above."
```